A lawyer who recently moved from a litigation firm to a hospital system's legal department must write her first workplace inquiry report and wonders what order the parts should come in.

The memo template in the internal-investigation skill, in the employment-legal plugin of Anthropic's claude-for-legal repository, supplies an order that the skill describes as following standard internal investigation memorandum practice. The memo opens with the work-product header, which differs by user role. A heading block follows with status PRELIMINARY DRAFT, and To and From are left for the attorney to fill in.

The sections then run: Executive Summary, Background and Scope, Methodology, Factual Findings, Credibility Assessment, Relevant Policies, Conclusions, Recommendations, Appendix A (Chronology of Events) and Appendix B (Documents Reviewed). The skill warns that marking a document with the header does not itself create privilege.